**`invalid_grant` on the first refresh response**

`invalid_grant` is the error value that means a customer's refresh token can't be used now in Claude Platform Linked billing (Claude Platform OAuth beta). When the body of the first refresh response has `"error": "invalid_grant"`, Anthropic's Python sample leaves the connection on hold, saves `hold_reason="invalid_grant"`, and raises `RefreshOnHoldError`. In the code, `held` is the record saved with `on_hold=True` before sending, `error_body` parses the JSON body, `save_tokens` writes to the secret store, and `hold_error` builds the exception.

```python
if error_body(response).get("error") == "invalid_grant":
    save_tokens(connection_id, replace(held, hold_reason="invalid_grant"))
    raise hold_error(connection_id, "The refresh returned invalid_grant.")
```